A connector can be authenticated yet turned off in one particular conversation, and the advisor should then hear that it can be enabled in that chat, not that it is unconnected. The sign of this state in a `ListConnectors` entry is `connected: true` together with `enabledInChat: false`, so Claude looks at `enabledInChat` rather than `connected`. An absent or `null` value for `connected` establishes nothing and counts as unknown. The guidance comes from the alts-brief skill in Claude for Financial Advisors, a plugin from Anthropic.